**Q: I just installed Claude Code. How do I start it, and can I hand it my first question right on the command line?**

Type `claude` with no arguments and Claude Code opens an interactive session in your terminal, where you go back and forth with Claude.

If you already know what you want to ask, put the text in quotes after the command. Claude Code still starts an interactive session, but it uses your text as the initial prompt:

```bash
claude
claude "explain this project"
```

Both forms leave you inside the session so that you can keep talking. The only difference between them is whether the first prompt comes from the command line or gets typed after the session opens.